Having submitted a large group of quiz-writing prompts to Claude in one go, the developer of a language-learning site is unsure when the answers are available and how to read them out.

A group submitted through `client.messages.batches` is a Message Batch. It has been processed when `.processing_status == 'ended'`. From then on, the Anthropic Python SDK gives access to the output through `client.messages.batches.results(batch_id)`, which returns entries to loop over:

```python
import anthropic

client = anthropic.Anthropic()
batch_id = "batch_abc123"
result_stream = client.messages.batches.results(batch_id)
for entry in result_stream:
    if entry.result.type == "succeeded":
        print(entry.result.message.content)
```

Two checks apply at different levels. The batch's `processing_status` tells her that results can be fetched, and each entry's `entry.result.type` tells her whether that request succeeded. For entries marked `"succeeded"`, the quiz content is in `entry.result.message.content`.